Besides reading an agent, `/claude-api managed-agents-secure` scans local files by default. This subcommand of the `claude-api` skill bundled with Claude Code, which audits Claude Managed Agents (beta) agents against "Secure your Managed Agents deployment", searches the files in the current folder for text that looks like a secret key. For any match, it lists only the name of the file. The scan is optional: ask the skill not to perform it and it is skipped. No files are changed.